Members of a Claude for Government organization can carry Claude Desktop data to a new computer in a zip file only once an administrator allows it. Other deployments set `claudeAiImport` keys, but Claude for Government uses an admin portal setting instead. An organization owner or tenant administrator opens **Settings > Config > Product availability** and turns on the switch named **Export and import between computers**.